Supporting everyday work while limiting the risk of misuse is the purpose behind the fallbacks and blocks on three Claude models. When a request belongs to a small, higher-risk group, one of two things happens: a less capable model takes it over (a fallback), or it is stopped outright (a block). The majority of what people send never meets either outcome. The models that behave this way are Claude Opus 5.6, Claude Opus 5.5 and Claude Opus 5.